**Access, cost and monitoring controls for Claude Cowork in the enterprise**

An organization that deploys Anthropic's Claude Cowork widely has a set of enterprise features for managing it. They are role-based access controls, group-level spend caps, usage analytics and OpenTelemetry support for monitoring, and granular admin controls over connectors and tools. These features answer three administrative questions: who may use what, how much a team may spend, and how usage is observed.

The first question is handled by role-based access controls. An admin creates groups and assigns custom roles, and in doing so scopes the capabilities that each team can use. The capabilities that can be scoped in this way include Cowork, Code, web search and connectors, among others. Cowork is intended for knowledge work and Code for engineering.

Spending is the second question, and here the group is again the unit of control. A group-level spend cap is a limit on spending that is set for a group. Anthropic's claim for these caps is that they give predictable per-team costs without limiting individual productivity.

For the third question, usage analytics are available in two places, the admin dashboard and the Analytics API. Expanded OpenTelemetry support is also part of the monitoring feature set. Anthropic lists these alongside granular connector permissions under the single heading of monitoring and admin controls.

Connectors therefore appear twice in the scheme. They are one of the capabilities that role-based access controls can scope by team, and they also have granular permissions of their own among the admin controls.